**`listQueues`, `queueCreate`, `getAQueue`, `queueUpdate` and `queueDelete`**

These five operation IDs are the basic queue operations of the Zoom Contact Center API. `listQueues` and `queueCreate` share the collection path and differ only in HTTP method. The other three act on one queue, identified by the `{queueId}` path parameter. Paths sit under `https://api.zoom.us/v2`.

```
GET    /contact_center/queues            listQueues
POST   /contact_center/queues            queueCreate
GET    /contact_center/queues/{queueId}  getAQueue
PATCH  /contact_center/queues/{queueId}  queueUpdate
DELETE /contact_center/queues/{queueId}  queueDelete
```